How many operations can one agent carry? A city's parks department needs the answer, since its asset-management MCP (Model Context Protocol) server lists 300 tools, from bench repairs to irrigation schedules. The plan was to wrap all of them as custom tools for a Claude Managed Agents (beta) agent, served by a worker in a self-hosted sandbox.

An agent's `tools` array is capped at 256 entries. Wrapping does not bundle a server into one slot: every wrapped tool occupies its own entry. The built-in agent toolset takes one additional entry.

```python
tools=[
    {"type": "agent_toolset_20260401"},
    *[to_custom_tool(tool) for tool in chosen_tools],
]
```

In this Python fragment, `to_custom_tool` is the developer's function for turning an MCP tool into a `custom` declaration. With the toolset as the only other entry, `chosen_tools` can hold up to 255 items. The department should declare just the tools it intends the agent to use.